Tomás is building a tool that lets warehouse staff show an AI agent how they book an outgoing shipment. He has a week for the first version and needs to know the least his recorder can save while still being useful.

Anthropic answers this in "Best practices for computer and browser use with Claude" (May 13, 2026). A workflow demonstration is a recording of a person performing a task, which is later given to Claude as context when it carries out the same workflow. The article recommends capturing, at minimum, four things: click events, keyboard input, navigation changes, and a screenshot at each action. Together these record what was done, where it happened, and what the screen looked like. Voice narration is optional, so Tomás can leave it out at first. The recommendation applies to the Claude 4.6 family (Opus 4.6, Sonnet 4.6, Haiku 4.5) and Claude Opus 4.7.